**`attestation` set to `null`: which attestations are withheld**

`attestation` is `null` in the Claude Compliance API Security posture response both when nobody attested and when an attestation exists that the response leaves out. Three kinds are never shown: Failed (`control_failed`) attestations on any control, Completed attestations on automatic controls, and attestations of any value on information-only controls. An accepted risk on an automatic control is also `null` while the check passes on the accepted value. The Activity Feed records the omitted kinds too, so a `null` here is no proof that a control went unattested.